A developer at a ticketing company has shut down the servers behind an outdated link from Claude to an events database. The entry still appears in the claude.ai admin list next to its successor, and he wants it retired.

The step that fits is archiving. In Claude Enterprise, after replacing an MCP tunnel marked "This is a beta tunnel" and stopping its old install, he asks the Owner to open the tunnel with the old domain and select **Archive** in its three-dot menu.

Archiving is permanent, so the Owner should pick the tunnel by its old domain and leave the replacement alone. No token cleanup comes beforehand, since this kind of tunnel has no connect or setup tokens to revoke first. Deleting the old install's credentials follows the archive step.